**Q: How can I tell what my Claude Code skills cost in context, and which ones are the worst offenders?**

The cost comes from the skill listing, the names and descriptions that Claude Code loads into context. Three tools help:

- `/doctor` estimates the listing's context cost and names its biggest contributors.
- `/skill-doctor` finds skills worth turning off. It requires Claude Code v2.1.252 or later and isn't available in sessions that skip feature-flag fetching. Run it in the terminal of the machine hosting the session, not over Remote Control.
- `--debug` shows the debug log, where Claude Code writes a warning when the listing exceeds its character budget.